Sofia is the Owner of her startup's Claude organization and assumed that gave her enough authority to link the company's Slack. She sent `@Claude connect` and got no code, only this: "Only Slack workspace admins (or Enterprise Grid org admins) can link this workspace to a Claude organization."

Claude Tag checks her Slack role here. Slack reported that she doesn't hold the workspace admin role, so no pairing code, the code that links the workspace to a Claude organization, was issued. Her Claude Owner role doesn't satisfy that check. Sofia needs a Slack workspace admin to run `@Claude connect` instead; on Enterprise Grid, a Grid organization admin works too. When the right person sends the command, the reply contains a pairing code, which they then pass to whoever runs setup in the console.